**We paused all Claude traffic on Friday after our encryption key broke, fixed it over the weekend, and resumed on Monday. Why did `external_key.recovered` never come?**

The pause is the likely reason. In organization webhooks (beta on the Claude API), `external_key.recovered` follows `external_key.failed` once the customer-managed encryption key works again when Anthropic actually uses it. If no request uses the key within about a day of the last refusal from your key management service, Anthropic stops waiting for a success, and the event might never be sent.

With steady traffic, meaning about one Messages API request a minute in each workspace that uses the key, the event usually arrives about 30 minutes after the key works again. Lighter traffic makes it slower. For your case, validate the key and test each workspace directly.